# Request to a cloud administrator: a bucket for self-hosted Claude Managed Agents

**Purpose.** Our self-hosted Claude Managed Agents deployment runs on Kubernetes, and we are turning on its Files API, which is in preview. The server keeps the contents of each file in a bucket, called the file store. Please create that bucket and grant the access listed here.

**The bucket**

- Make it private.
- Reserve it for this use, with nothing else stored in it.
- Leave off any rule that deletes, archives or locks objects.
- If the cloud is AWS, create it in the account that holds the server's identity.

**Access for the server's workload identity**

| Cloud storage | Grant | Value that we will set for `store` |
|---|---|---|
| Amazon S3 | Get, put, delete and list objects, and abort multipart uploads | `{backend: s3, s3: {bucket: <bucket>, region: <region>}}` |
| Google Cloud Storage | Storage Object User role | `{backend: gcs, gcs: {bucket: <bucket>}}` |
| Azure Blob Storage | Storage Blob Data Contributor role | `backend: azure` with, for example, `azure: {account: acmecmafiles, container: files}` |

The value goes under `server.config.files.store` in our server values file, so please send back the names it needs: bucket and region for S3, bucket for Google Cloud Storage, or account and container for Azure.

**Who must not have access.** Grant access to this one deployment only. A server that runs on a copy of our database, as a staging server might, is able to delete the files.

**Work that falls to us.** Backups of the database leave file contents out, and the server applies no encryption to them. Please plan with us how the bucket itself will be backed up and encrypted.